**So I named my experiment folders `v1-better-prompt` and `variant_a` to remember which was which, and now neither appears in my eval report. There's no error either. I'm using `/claude-api build-eval`. What happened?**

The report builder ignored them because of their names. Variant directories, which each hold results for one version of your Claude app, must be named exactly `baseline` or `v<N>`: `v1`, `v2` and onward. Anything that doesn't match, including `v1-better-prompt` and `variant_a`, is skipped silently.

Rename the folders to `v1` and `v2`. To keep track of which is which, put the descriptive name in the first line of each directory's `change.md`, the file that explains what changed and why.